To put the results of a cloud code review on the pull request itself, Claude can publish them as a PR comment under your GitHub account once the review finishes. Two conditions apply: the review must target a pull request on `github.com`, and you need Claude Code v2.1.227 or a later version. The review that offers this option is ultrareview, which you launch in Claude Code with the `ultra` argument to `/code-review`.